**Q: I want DPoP on a server I'm connecting to by URL in mcpdo. I figured that needed a catalog setting. Does it?**

It doesn't. `mcpdo`, the MCP Inspector's experimental connection client, accepts `--dpop` on `connect`, which sender-constrains the server's tokens with DPoP (RFC 9449) for that connection. For an ad-hoc target such as a URL, the flag is the only way to set it:

```bash
mcpdo connect https://example.com/mcp --dpop
```

A catalog entry with `oauth.dpop: true` already gets this behavior, so the flag isn't needed there. DPoP set with `--dpop` applies under enterprise-managed authorization as well.